**I'm trying to work out why I'd bother hooking my meeting notes up to Claude. What benefit does Meeting.ai actually claim?**

The claim in Meeting.ai's listing on the Claude marketplace is about accuracy: with meeting notes as context, Claude can get tasks done accurately based on what was decided in your meetings. That statement is the listing's own description of the connector. The listing illustrates it with tasks that depend on an earlier decision, such as building a slide from what a project standup decided, or drafting a client follow-up email that lists decisions, owners and next steps. Connecting a Meeting.ai account supplies that context in the form of meeting summaries, transcripts, and visual notes.